`DlpWebhookStatusError` marks any HTTP status other than 200, a redirect included, from the AI security server behind Claude Enterprise Inference hooks. Two related errors cover the rest of the reply. `DlpWebhookTimeoutError` means no verdict arrived within the timeout you set. `DlpWebhookResponseError` means the status was 200 but the body wasn't a valid verdict or exceeded 64 KiB. All three count toward the circuit breaker, which stops enforcement after sustained failures. The exception is shadow mode, where denies block nothing and no error counts.